A data analyst shares a reporting skill by putting `SKILL.md` at the top of her team's repository, which also serves as their Claude Code plugin marketplace. Everyone runs v2.1.295 or later, which normally fetches only the git submodules holding plugin files. Yet each clone still pulls in every submodule, including a bulky archive of sample datasets.

The placement of `SKILL.md` explains it. Claude Code fetches every submodule when it can't tell which ones hold plugin files. A `SKILL.md` at the root is one such case, because the whole repository then counts as one skill's directory.

The same fallback applies when Claude Code can't read a file it relies on: the marketplace file, one of the plugin's config files, or `.gitmodules`. Someone seeing this symptom without a root `SKILL.md` should check those files.